**The `ce-project-tags-2026-10-09` beta header**

`anthropic-beta: ce-project-tags-2026-10-09` is the beta header that every request to List Project Tag Keys (`GET /v1/organizations/apps/project_tag_keys`) in the Claude Admin API must include. The SDKs and the `ant` CLI send it for you. A raw HTTP client such as curl has to set it explicitly, and a request that lacks it returns `404`. The endpoint is part of the project tags beta for eligible Claude Enterprise organizations.

```bash
-H 'anthropic-beta: ce-project-tags-2026-10-09'
```